Yuki merely switched from her browser back to VS Code, and Claude stopped following up on her pull request, citing `git's settings changed`.

The follow-up is a watch, Claude Code's ongoing work on a pull request after `/ship`'s review or `/steward`. A watch ends when something changes a file that `gh`, `git`, or `/steward` relies on. Two places are worth checking:

- **Git's settings:** `git push -u`, `git branch -u`, and `git remote add` change them. An editor such as VS Code can also add a setting to `.git/config` when it opens the repository or when she switches back to it.
- **`.claude/settings.local.json`:** Claude Code writes this file when a permission prompt is answered with "Yes, and don't ask again".

Yuki reviews the change in `.git/config`, then types the command that the `Stopped watching` line gives to start the watch again.